**Wedding planners staring at a spinner**

Seating charts for large weddings take Claude a while to arrange, and planners using an event app see nothing but a spinner. Some of them refresh the page, assuming the job has stalled. The developer would like to show what Claude is working on in the meantime.

Progress updates, part of the thinking feature on the Claude API, are the thing to look at. They arrive as blocks in the response and can be streamed, so the app can show them while the response comes in. Availability depends on the model, so the developer must first confirm that the app's Claude model writes progress updates. The app also needs handling for responses that stop early. Anthropic's Progress updates reference states which models write the updates, where the blocks sit, how they stream, and what to do about early stops.